A florist's delivery agent is supposed to sign in to a courier's MCP server, the service that provides its tools. The developer gave the Terraform resources similar names, expecting that to link the stored token to the server, yet the two aren't paired. Comparing them, he sees one address on the credential and another on the agent:

```text
credential mcp_server_url:  https://tools.courier.example/mcp
agent mcp_servers entry:    https://staging.courier.example/mcp
```

The API matches a vault credential to an agent's MCP server by URL alone. Resource names in the configuration play no part. In the Anthropic Terraform provider, which is in beta, the `mcp_server_url` of the `anthropic_beta_vault_credential` must be the same URL as the agent's `mcp_servers` entry.

He corrects the agent's entry to the production address so that the two values are identical, and applies the change.